A senior developer knows her system well and is typing out how to make a rushed change for a major client. She wonders whether an AI in the chat would simply follow along if she missed something.

The Claude Tag guide for startups (November 13, 2026) describes a case at Valence, which works with the world's largest employers and offers Nadia, an AI coach. An engineer explained in Slack how to address an urgent product change requested by an important client. Claude Tag, which is Claude working in a Slack channel, identified additional changes that were needed because the same configuration lived in two spots. Without that, the initial change would have been incomplete.

Sameer Bansal, principal AI engineer at Valence, said: "It didn't just agree with the expert. It caught duplicated configuration, the kind of thing humans lose track of."